# Comparing the Three Inline Markers in litigation-legal

Skill outputs and drafts from the Litigation Counsel Plugin (litigation-legal) in Anthropic's claude-for-legal repository carry three inline markers. The plugin's README says of them: "They are not disclaimers — they are action items". Each marker points to a different kind of gap and calls for a different response.

| Marker | What it flags | What must happen |
|---|---|---|
| `[CITE: specific cite needed]` | A placeholder for a legal authority | Counsel fills or confirms it before sending |
| `[VERIFY: specific fact]` | A factual assertion not yet confirmed to source | Counsel verifies it before relying on it |
| `[SME VERIFY: specific judgment call]` | A judgment, such as a merit read, significance tag, objection strength or privilege status | A subject-matter expert reviews it |

The markers divide along the line of authority, fact and judgment. `[CITE: ...]` concerns legal authority, `[VERIFY: ...]` concerns a statement of fact, and `[SME VERIFY: ...]` concerns an assessment.

The third marker also defines its reviewer. SME stands for subject-matter expert and here means a licensed attorney qualified in the relevant jurisdiction or area. According to the README, this marker is used liberally, and anything judgment-heavy should carry it.

A single rule covers all three. While any marker remains unresolved, the draft or triage that contains it is not final, however polished it reads.